Lena, a recruiter, notices a small lock icon beside a Slack tool in Claude. The tool runs fine, but Claude checks with her every time, and she can't find a way to tell it to stop asking.

The lock means the tool is capped at "Always ask." On a Claude Enterprise plan, a member whose role is "Custom" has an effective ceiling for each connector tool, set by the stricter of the organization-wide tool policy and her highest role grant. With a cap of "Always ask," the tool works, but her personal approval menu lists only "Needs approval" and "Blocked." Claude asks before each call in chats and in tasks she starts.

Lena can't lift the cap from her own settings. An administrator would have to raise whichever layer is set to "Always ask" so that both read "Always allow."